**What the CA fingerprint command can leave out**

The CA fingerprint command for a Claude Enterprise MCP tunnel install can miss an old certificate authority (CA) that the proxy is still using. Its output therefore needs a supplement before anything is revoked. Take the old fingerprint from your records and add it to the in-use list when a CA replacement failed or isn't finished, or a CA was lost, and some proxy might still serve the old server certificate. Proxies on added hosts count. Research preview tunnels are covered on release 3.0.0 or later only.